**An obsolete setting no longer blocks the gateway**

Viktor runs the Claude apps gateway for his company. His configuration includes settings for Claude Desktop, and he worries that one outdated entry could keep the gateway from coming back up after a restart.

Claude Code 2.1.341 (December 9, 2026) eased that failure. It changed the gateway to start with a warning, instead of not starting, when a `desktop` setting is one that Claude Desktop has removed.

On 2.1.341 or later, Viktor's gateway starts despite such an entry, and he should read its startup warnings and clean up the removed setting. One release earlier, 2.1.340 (December 8, 2026) had added gateway startup warnings for four settings that Claude Desktop was to stop accepting on December 17, 2026, such as `chatTabEnabled`.